Anyone reading Claude API code in Ruby may take the extra underscore on the system prompt argument for a typo. It is deliberate. The word `system` already names a Ruby method, `Kernel#system`, and the Anthropic Ruby SDK avoids shadowing it by giving its own argument a slightly different name. The system prompt is therefore passed as `system_:` rather than `system:`.

```ruby
message = client.messages.create(
  model: :"claude-opus-5-6",
  max_tokens: 16000,
  system_: [{ type: "text", text: "Reply in short paragraphs." }],
  messages: [{ role: "user", content: "What is a mutex?" }]
)
```